Sven maintains an open-source MCP server for a chat tool in his spare time. He wants agents to react to new messages, but he fears that doing it properly means building storage, streaming and outbound callbacks all at once.

The Model Context Protocol Events extension demands none of them in particular. SEP-3415 (created 2026-10-05, Final) makes no delivery mode mandatory, because mandating any one would place an unacceptable burden on implementers:

- Poll needs a history or a buffer.
- Push needs a held connection.
- Webhook needs outbound HTTP and SSRF (server-side request forgery) hardening.

The extension itself is opt-in. Sven can implement the mode that his hosting supports and advertise it per event type in `events/list`. A client asking for a mode that the event type does not offer gets `Unsupported` (`-32026`). The decision may be revisited if deployments converge on a common subset.